**I'm used to token deltas from other streaming APIs. What does each element contain when I stream Claude's answer in a SwiftUI app with Apple's session API?**

Each element holds the whole response so far. With Claude for Foundation Models, the beta Swift package that plugs Claude into Apple's Foundation Models framework on OS 27, `streamResponse(to:)` on a `LanguageModelSession` delivers the answer incrementally as cumulative snapshots, not deltas:

```swift
let stream = session.streamResponse(to: "Explain how tides work.")
for try await partial in stream {
  print(partial.content)
}
```

Since every `partial.content` already includes the text that came before it, replace what you display on each iteration. Concatenating the elements, as you would with deltas, would repeat the earlier text.